**When to allow port 443 for Azure DevOps or AWS CodeCommit on 3P**

Port 443 on the service's HTTPS host is what a Claude Desktop on third-party (3P) administrator should allow while moving Azure DevOps or AWS CodeCommit from Git over SSH to HTTPS. The move is needed because SSH access to these services will stop working in chats and tasks. The condition that calls for this step is visible in the allowed hosts configuration, `allowedEgressHosts`: an existing entry for either service that ends in `:22`.